A value such as `claude_gen_file_abc123` is the example the Claude Compliance API documentation gives for the identifier of a generated file, that is, a file the assistant created through tool use. The identifier is an opaque string. When metadata is fetched from `GET /v1/compliance/apps/chats/generated-files/{claude_gen_file_id}`, it appears in the `GeneratedFileRetrieveResponse` object under the field named `id`.